**`match.condition` in Claude Tag domain entry updates**

`match.condition` is a response field on a Claude Tag domain entry, the Bundle rule that allows or blocks matching requests. It holds an extra condition in Common Expression Language (CEL), or `null` if there is none. The Claude Tag API (beta, Claude Enterprise organizations only) can't set this field. Code that reads an entry and sends it back as an update must therefore leave `match.condition` out, and it should send only the `match` and `action` objects.